**Q: At Ramp, was it the security team that built the plumbing for agent access?**

It was, according to Ramp CTO Rahul Sengottuvelu. In an Office Hours conversation, Boris Cherny of Anthropic asked whether enforcing controls on agents was the security team's job or whether Ramp federated out the design of those systems. Sengottuvelu replied that the infrastructure had been built by the security team, which is very closely involved in this work. The team helped set up the network access policies and helped get the keys. He added that security team members are themselves regular users of the agents.